Managed Agents includes web fetch, Claude's tool for retrieving webpages and PDF documents, as part of the agent toolset, and it is on by default once that toolset is added. Availability covers all models on the Claude API, Claude Platform on AWS, and Claude Models on Google Cloud (Anthropic managed). Configuration is narrower than in the Messages API: domain lists (with no paths) and `max_content_tokens` go on the toolset's `web_fetch` entry, while `max_uses`, `citations` and `cache_control` are not available.